While writing TypeScript types for an in-house Model Context Protocol (MCP) toolkit, Lena needs to know where a server's logo and home page belong, and which properties her validator may treat as missing.

MCP proposal SEP-973 (created 2025-07-15, status Final) places them on `Implementation`, the object that describes the MCP implementation:

```typescript
export interface Implementation extends BaseMetadata {
  version: string;
  icons?: Icon[];
  websiteUrl?: string;
}
```

The `version` string is required. The `icons` property is an optional list that clients can use to display the implementation in a user interface, and `websiteUrl` is an optional URL of the implementation's website. Lena's validator should accept objects that omit either or both. The proposal is preserved as a historical record, so the current MCP specification and its changelog decide if the shapes differ.